**Too many one-off adapters**

A logistics team has written custom glue code so that its Claude-based assistant can reach a shipment database, a ticket tracker, and a file store. Each connection works differently, and every new data source means another adapter.

Model Context Protocol (MCP) addresses this kind of sprawl. It is an open protocol that standardizes how applications provide context to large language models. A handy comparison is a USB-C port for AI applications: one unified way to connect AI models to different data sources and tools.

With MCP, AI systems can maintain consistent context across interactions and reach external resources in a standardized manner. The team can move its three connections onto the protocol in place of three private conventions. Details of the protocol are published at https://modelcontextprotocol.io/.